A QA tester has just installed a browser research assistant and must decide whether the first run passed. She wants to know what a healthy answer looks like from start to finish.

In the Chat SDK × Claude Managed Agents quickstart (anthropics/claude-quickstarts), she opens `http://localhost:3000`, clicks **New chat** and asks for a brief on any topic. An acknowledgment should appear within seconds. The activity feed, a live view of the agent's tool calls, then fills with searches for one to three minutes. The brief types itself out next, provided her organization has token previews from the 2026-07-01 Managed Agents update. The turn ends with a collapsed tool-call trace and a **Brief ready** card that shows the turn's stats and links to the session trace.